**Using your own Entra app with Claude for Outlook**

Your own Entra app is a single-tenant application that an organization registers in the Microsoft Entra admin center for the Claude for Outlook add-in to use in place of Anthropic's multi-tenant application. It serves organizations whose policy does not permit consenting to a third-party multi-tenant application. Data flows exactly as it does with Anthropic's app, and the Microsoft Graph token stays in the user's Outlook client in both setups. What changes is ownership: approval and Conditional Access policy sit entirely under an application the organization owns.